**Backgrounding only the calls that turn out slow**

A custom tool may finish in a second on one call and take minutes on the next. A Claude API application can give it a few seconds and reply that the work is still going only when it hasn't completed. It could instead always reply that way for a slow tool, or define its own input, say `run_in_background`, so that Claude picks. All three policies work because no part of a tool definition declares it async. On models that support async tools, the running result (`"status": "running"`) sent for an individual call is what makes that call async.